**One iteration of a hand-written Claude agentic loop, step by step (Python)**

An iteration of the agentic loop (the cycle that runs tools until Claude stops requesting them) performs five steps in order on the Claude Messages API:

1. Find the `tool_use` block or blocks, which are tool requests, in `response.content`.
2. Run each requested tool.
3. Append `{"role": "assistant", "content": response.content}` to `messages`.
4. Append a user message holding the `tool_result` blocks.
5. Call `client.messages.create` again and assign its return value to `response`.

The `while response.stop_reason == "tool_use":` condition then checks the new `response`.